**The `extract()` call in "Knowledge graph construction with Claude"**

In the Claude Cookbook guide "Knowledge graph construction with Claude", `extract()` sends one document to Claude through the Anthropic Python SDK. `client` is `anthropic.Anthropic()`, `EXTRACTION_MODEL` is `"claude-haiku-5-5"`, `EXTRACTION_PROMPT` is a template with a `{text}` slot, and `ExtractedGraph` is the Pydantic model holding entities and relations. The typed result is read from `response.parsed_output`.

```python
def extract(text: str) -> ExtractedGraph:
    response = client.messages.parse(
        model=EXTRACTION_MODEL,
        max_tokens=4096,
        messages=[{"role": "user", "content": EXTRACTION_PROMPT.format(text=text)}],
        output_format=ExtractedGraph,
    )
    return response.parsed_output
```